ClaudeForFoundationModels 0.2.2, dated 2026-09-28, added the model `claude-sonnet-5-5` to the project in the anthropics/ClaudeForFoundationModels repository. That addition was the only feature listed for the release. Version 0.2.1 had preceded it by six days and added `claude-opus-5-5`, and version 0.2.3 followed on 2026-10-07 with `claude-haiku-5-5`.